**How can I tell which of our end users sent a flagged message, and when?**

Open the message's Transcript, the JSON copy that accompanies a Safety Case in Enterprise Frontier Safeguards (beta). Its `request` includes the `metadata` parameter you sent, which holds `user_id`. Messages from Claude Managed Agents sessions are an exception, because they carry the session ID there. `request_time` is when Anthropic recorded the message.

The remaining fields are `id` (the message ID), `response` (Messages API format like `request`, and it can be `null`), `organization_uuid`, `workspace_uuid`, `source` (where the message came from), and `schema_version`. Note that `workspace_uuid` is the workspace's UUID rather than its `wrkspc_` ID, and it is `null` when the message names no workspace.